**Making `dontAsk` appear in the Code tab**

Setting the `permissions.defaultMode` key to the value `dontAsk` adds an entry to the permission mode selector of Claude Desktop's Code tab for new local, SSH, and WSL sessions. The key can go in server-managed settings or in the managed settings on your computer; `~/.claude/settings.json` also works for a local session. Windows users should keep WSL sessions on first, then add the managed settings file. A third-party provider needs Claude Desktop v5.11492.0 or newer, and a WSL session needs v18.57950.0 or newer. The entry that appears is Claude Code's `dontAsk` mode.